**Q: How do I get self-hosted Claude Managed Agents? I'd like to try workload authorization grants but can't find where to start.**

Contact your Anthropic account team, because access to self-hosted Claude Managed Agents is requested through them. It's worth checking first whether you belong to a Claude Console organization that already has access. If you do, sign in to the Claude Console at https://platform.claude.com and switch to that organization. Workload authorization grants, the beta feature in which your server gets an OAuth access token for each agent, are part of agent identity in the self-hosted product.